**When a Claude project is the right choice**

Projects, the self-contained workspaces in Claude with their own knowledge base and instructions, are particularly valuable for ongoing work rather than a one-off question. Three signs point toward creating one. The first is reference material used again and again, such as meeting notes, survey results, reports or historical data. The second is a consistent requirement for how Claude responds, such as always using formal language, always citing sources or always following a template. The third is a team need, where multiple people should work from the same foundation; sharing a project requires a Team or Enterprise plan.